**Setting API parameters or a key for a single cell**

To set API parameters in a cell that calls Claude, list them as extra arguments following the prompt and the model. To make a particular cell use a given API key, pass that key with "api_key". Both options belong to the cell-based CLAUDE function, as described in the evaluation output of the Claude Cookbook's RAG (Retrieval Augmented Generation) guide from July 2, 2024. An answer in that run was marked false for omitting the "api_key" option.